Duty, breach, causation and damages form the four-element starting point for a negligence chart, drawn from Restatement (Second) of Torts § 281. A New York matter shifts to the PJI 2:10 pattern instruction, whose wording on proximate cause is slightly different. A California matter moves to the pattern instruction CACI No. 400, and CACI 418 covers negligence per se where it applies. These formulations are set out in the civil mode of the `claim-chart` skill, which belongs to the litigation-legal plugin in Anthropic's claude-for-legal GitHub repository.